**The Three Phases of Financial Analysis in Claude**

Claude Academy recommends organizing financial analysis in Claude into three phases: Retrieve, Analyze and Create. The order mirrors a traditional analytical workflow. Data comes in from integrated sources, the analysis turns that data into insights, and the insights are packaged into deliverables that support a decision. The structure keeps an analysis complete while leaving room for different objectives.

*Retrieve* establishes the factual foundation. Claude pulls data from integrations, which are outside data providers that have been enabled for use with Claude. Two examples are Daloopa, which covers SEC filings and company fundamentals, and S&P Global, which covers comprehensive market data. Using a provider's data may require a separate subscription or API key from that provider.

*Analyze* is where raw figures gain meaning. Claude processes and interprets what was retrieved in order to identify trends, calculate metrics and generate insights. Its tools in this phase are calculations, comparisons and pattern recognition. A table of quarterly revenue, for instance, becomes a statement about whether growth is accelerating, decelerating or holding steady.

*Create* turns the analysis into something that other people can read and act on. Claude can generate investment memos, presentations, financial models and interactive dashboards, each a format suited to decision-making and communication.

An analyst studying one company therefore writes three kinds of prompts in sequence: a request for the numbers from a named provider, a request for calculations and comparisons on those numbers, and a request for the finished document.